**Design note: admin automation on Claude Platform on AWS**

*Context.* Our team reaches Claude through Claude Platform on AWS and wants to script organization administration with the Admin API. Only part of that API is available on this platform, which shapes the design.

*Connection.* Requests go to the base URL of Claude Platform on AWS and authenticate with that platform's credentials. The usual Admin API credentials, such as a Console Admin API key or an `org:admin` access token, are not what we use here.

*In scope.* These are the only Admin API endpoints offered on this platform:

* Workspaces: create, get, list, update and archive on `/v1/organizations/workspaces`.
* External keys for customer-managed encryption keys (CMEK): register, get, list, update and delete on `/v1/organizations/external_keys`. A key is validated when it is attached to a workspace.
* Telemetry destination endpoints.
* Compliance settings: get and update on `/v1/organizations/compliance_settings`, which read and change the Compliance API setting.
* Usage and Cost Analytics, in beta: `/v1/organizations/analytics/usage` and `/v1/organizations/analytics/cost`.

*Out of scope.* Member, invite and API key endpoints are absent from that list, as are the Rate Limits API endpoints, so the scripts won't call them.

*Operating habits.* Of Anthropic's Admin API best practices, the workspace ones fit these endpoints: give workspaces meaningful names and descriptions, and archive the unused ones. The others are regular audits of member roles and permissions, deletion of unneeded pending invites, clear key names, monitoring key usage, checking `expires_at`, and periodic key rotation.